Standup, end-of-day and weekly reviews come ready-made for managers who use Claude with the Supersei sales CRM. Someone with the admin role can go further and, by asking Claude, manage users, roles, scoring rules, custom fields, pipeline stages and workspace settings. Both sets of features belong to Supersei CRM, a connector found in the Claude marketplace on claude.com.